**curl one-liner for listing org rate limits on the Claude API? Is the version header mandatory?**

This command calls the beta List Organization Rate Limits endpoint at `api.anthropic.com`, reading your key from the `ANTHROPIC_API_KEY` environment variable and sending it as a bearer token:

```bash
curl https://api.anthropic.com/v1/organizations/rate_limits \
    -H 'anthropic-version: 2026-10-21' \
    -H "Authorization: Bearer $ANTHROPIC_API_KEY"
```

For this endpoint, `anthropic-version` is an optional header, so it isn't mandatory; the example sets it to `2026-10-21`. The request is a plain `GET` and returns your organization's Messages API rate limits, grouped into one entry per rate-limit group.